**Which model and parameters rerank the documents**

To get a ranking of retrieved documents, the Claude Cookbook guide on retrieval augmented generation (July 2, 2024) sends one user message holding the prompt, allows 1024 output tokens, and stops generation at the closing tag of the index list. The model that does the ranking is `claude-haiku-5-5`. In the `anthropic` Python library, these settings are arguments to `client.messages.create`, called inside the guide's `rerank_results` function:

```python
response = client.messages.create(
    model="claude-haiku-5-5",
    max_tokens=1024,
    messages=[{"role": "user", "content": prompt}],
    stop_sequences=["</relevant_indices>"],
)
```